A building surveyor named Tomasz plans jobs on an office laptop and checks them on an Android phone at the site. He has seen his project board appear inside a Claude conversation in the browser and wonders whether that only works at his desk.

The board comes from an interactive connector, a connector that displays an app from a connected service inside the conversation. Interactive connectors can be used in claude.ai on the web, in the Claude desktop app, and in Claude for iOS and Android, so his phone is covered along with his laptop.

He should not expect every service to behave like his task tracker. Each developer builds their own app, so what he sees and what he can do vary from one interactive connector to the next.